**When a training scenario leaks into everyday chats**

A sales trainer builds role-play exercises about an invented company in a Cowork project. In an unrelated chat, Claude seems to know about that invented company.

His organization deploys Claude Desktop with its own model provider, where memory is readable in two directions. In a project, Claude can read what it remembers about the user, and in chats and tasks outside projects, it can read the projects' memory. Claude can't change either memory from the other side. This sharing is on for every project, existing ones included, until it is turned off.

To keep the role-play project's memory apart, he opens **Memory** on the project's page and turns off **Use account memory**. If his organization has turned on the project coordinator, the switch is in the project's settings, under **Memory**.